The bot that drafts replies for a help desk sometimes sits silent for ten minutes before anything happens. Its maintainer would prefer it to give up sooner when the API hasn't even started answering.

In the Python Agent SDK, `API_TIMEOUT_MS` is the setting for this. It tells Claude Code how many milliseconds a single request attempt may wait for response headers. The default is `600000`, which is ten minutes, and the value applies to the main loop and to all subagents alike.

```python
from claude_agent_sdk import ClaudeAgentOptions

options = ClaudeAgentOptions(env={"API_TIMEOUT_MS": "120000"})
```

The variable covers only the wait for headers. Once they arrive, it places no limit on how long the streaming response runs. A response body that stops streaming midway is handled separately by Claude Code's stream watchdog and `CLAUDE_STREAM_IDLE_TIMEOUT_MS`.